For the AI Smart Summary feature in a Zoom Windows Meeting SDK app, the call to make is `GetMeetingAICompanionSmartSummaryHelper()`, which gives access to `IMeetingAICompanionSmartSummaryHelper`. That helper takes over from an older one, `IMeetingSmartSummaryHelper`, which the Zoom plugin's singleton hierarchy guide marks as deprecated. The guide belongs to a partner-built Claude plugin for Zoom integrations, found in Anthropic's knowledge-work-plugins repository on GitHub.

```
Use:         IMeetingAICompanionSmartSummaryHelper
Obtain via:  GetMeetingAICompanionSmartSummaryHelper()
Replaces:    IMeetingSmartSummaryHelper (deprecated)
```